**Q: If I raise Claude Sonnet 5.5 to `xhigh` effort, how often does it ask its advisor model for help?**

It asked on a minority of problems in Anthropic's small check. The setup paired Claude Sonnet 5.5 with a Claude Opus 5.5 advisor through the advisor tool, which lets a working model consult another model. Anthropic ran one attempt on each of 20 problems from SWE-bench Pro, a software engineering benchmark.

At `xhigh`, Claude Sonnet 5.5 consulted the advisor on 3 of the 20 problems without the advisor tool documentation's suggested system prompt for coding tasks. With that prompt, it consulted on 4 of 20. In each case the consultations came on its attempts with the most turns. At its default effort, `high`, it didn't consult on any problem.